**The Customer.io connector for Claude: scope of work**

The Customer.io connector, listed in the Claude marketplace, links Claude to a user's Customer.io accounts and workspaces. The connection runs through OAuth and carries read, write, and delete access. Its stated purpose is to create automations, segments, and emails, analyze campaign performance, and manage customer data inside a Customer.io workspace.

The listing describes what Claude can do today, and those abilities fall into four areas.

The first is messaging. Claude can build and edit automations, which the listing also calls campaigns, along with broadcasts and newsletters. For email content, it can draft a message, QA it, and publish it in Customer.io's Design Studio.

The second is audience and customer data. A user can define an audience in plain English, and Claude can create a segment from that definition. It can also inspect customer profiles and attributes and update them.

Measurement is the third area. Claude can analyze four kinds of results, namely deliveries, opens, clicks, and conversions, and it can diagnose deliverability.

The fourth area reaches beyond the workspace. Through the connector, Claude can set up integrations with the user's data warehouse, CRM, and other tools, and it can add the SDKs to the user's apps.